**I'm reading `fetch-reference.js` in the healthcare fraud-detection skill. How do clean CSV sources get into the database, and are the downloads kept?**

Two routes handle them in Anthropic's anthropics/healthcare fraud-detection skill, and they treat files differently.

A `cms-catalog` source is a data.cms.gov DCAT entry with a clean CSV. For this kind, `fetch-reference.js` resolves the URL from data.json, downloads it with curl and loads the table with `ingestCsv()`, which has an iconv fallback. The temporary CSV is then deleted.

A `csv`, `zip` or `mcd-coverage` source with an `ingest:` setting has a clean-header CSV after fetching or unzipping. It goes through `ingestLocalCsv()`, which runs:

```sql
CREATE TABLE AS SELECT * FROM read_csv(glob, …opts)
```

On this second route the raw files are kept.